Claude Tag gained a safeguard and a Slack improvement in the Claude Code 2.1.269 release. In admin settings, a confirmation dialog now appears before Connect all or Disconnect on a GitHub installation, which guards against accidental organization-wide changes. Scheduled routines in Slack channels also changed: a routine run can reply in an existing thread, where previously it always posted a new top-level channel message.